Customers of a moving company type "How much will it cost?" with no addresses, date or home size. The pricing tool behind the chat needs all of those, and the developer wants the assistant to ask first.

A sample interaction in a Claude support prompt can model that behavior. In Anthropic's Acme Insurance guide, `get_quote` is a client-side tool: Claude signals the call and its arguments, and the application does the calculation. The tool's schema lists these inputs:

```python
"required": ["make", "model", "year", "mileage", "driver_age"],
```

The guide's quote example asks four questions covering them: make and model, year of manufacture, approximate miles driven, and the primary driver's age. It closes with "Once you provide this information, I'll use our quoting tool to generate a personalized insurance quote for you."

The moving company's sample can likewise ask for each input its pricing tool requires, then say the estimate follows once the customer answers.